**Try again or Go back: which button should I press?**

*I'm in the Claude tab of Claude Desktop on third-party (3P), which my company runs through an LLM gateway. The `Your context window is full` card offers **Try again** and **Go back**. What does each one do?*

It depends on whether the underlying problem has been fixed. The card appears because a request to summarize and shorten your conversation, called compacting, failed. After the cause is fixed, **Try again** compacts the conversation and finishes the turn that stopped. While summary requests are still failing, use **Go back**. It removes your last message and puts its text back in the message box, so you can go on with a smaller request.